**Confirming an extracted record from Claude is complete and sourced**

Before an application stores fields that Claude pulled from a document, two questions apply to each one: does it have a value, and does it have at least one citation? A prompt that asks for "field: value" lines with a citation on each does not settle either question, because the Claude API guarantees neither outcome. A `due_date` line could be empty, or it could be filled in without any citation attached. Checking for both conditions in code is the final step of parsing one-line-per-field output from the citations feature.